**The "Sample Size Calculation Complete" report**

"Sample Size Calculation Complete" heads the message that the clinical-trial-protocol skill (anthropics/healthcare, Anthropic's GitHub repository) tells Claude to display once the sample size calculator has run successfully. It reports the size per arm, the unadjusted total and the dropout-adjusted total, and the last of these doubles as the final enrollment target. The figures go into Section 9.2 (Sample Size Determination) of the protocol.

```
• Sample Size Per Arm: [n_per_arm from calculation]
• Total Sample Size (Unadjusted): [n_total from calculation]
• Adjusted for Dropout ([dropout]%): [adjusted_n_total from calculation]
• Final Enrollment Target: [adjusted_n_total] participants
```